Claude Fable 5 was singled out by the author of "A field guide to Claude Fable 5" (claude.com, July 6, 2026), who wrote: "Claude Fable is the first model where I find the quality of the work is bottlenecked by my ability to clarify its unknowns." Unknowns here are the gaps between what the user gives Claude and the real constraints of the work. The author added that planning ahead isn't always enough, since unknowns can turn up deep in implementation or show that the problem should be solved in a different way altogether.